When your application has no tab state to report after a call to the Claude API's browser use tool, it expresses that by leaving out the `browser_state` content block, the structure that normally lists open tabs. The block is also left off any failed result marked `is_error: true` and any result that answers a tool other than a browser member. Where it does belong, one is the maximum: a single `tool_result` cannot hold two `browser_state` blocks.